**Q: I work in regulatory affairs at a medical device company and I'm no programmer. Is Claude's clinical trial protocol skill meant for someone like me, or is it a developer tool?**

You are exactly the intended user. The Clinical Trial Protocol Draft Generation demo skill for Claude is designed for regulatory affairs professionals at pharmaceutical and medical device companies. It targets people who need to draft clinical trial protocols and determine their regulatory pathway, and it lets them do so without writing code from scratch. You should still expect some preparation: it is a sample skill, so review its README.md file, go through the skill thoroughly, and adjust it to your workflow before uploading it.